**Four practice cases on signing in with Claude, with answers**

Signing in with Claude is a Beta Service, and its endpoints, parameters, and behavior can change. Each case concerns an OAuth app in the Claude Console.

**Case 1.** A desktop audio editor ships as an installer, and its maker runs no server. Which client type applies?

A public client. The deciding factor is a back end, a server that you run. Desktop, mobile, and CLI apps without one send no credential and skip client authentication setup. Apps with one are confidential clients.

**Case 2.** A flashcard site is static JavaScript. Its developer sees browsers listed under **Public client** in the Console. Should she pick that?

No. The token endpoint doesn't support CORS, so a browser-only app needs a back end added. She builds one and registers a confidential client, whatever the Console's list suggests.

**Case 3.** The maker of the audio editor asks for Linked billing on the public client. Can it be added?

It can't. Linked billing is limited to confidential clients, the type whose back end authenticates the app with a signed JWT or a client secret.

**Case 4.** A consultant works in a claude.ai organization, and his client uses Claude only through a cloud platform. Where does the app go?

Neither place works. The app must be created in a Claude Console organization on the first-party Claude API (`api.anthropic.com`), by someone who holds the Admin role in it. The client creates a separate organization on the Claude API for this purpose.